"We made the key. Who gets it?" writes a dairy cooperative to the vendor of its route-planning assistant. The developer had forwarded Anthropic's key setup template after filling in only the organization UUID.

That template, used when a customer holds their own key under Enterprise Frontier Safeguards (EFS) on Claude Platform, needs three edits before sending. The organization UUID is one. The second replaces every `<USER_PROFILE_ID>` with the customer's user profile ID, which looks like `uprof_011CZkZCu8hGbp5mYRQgUmz9`. The third adds where the customer should send the key details, which is the gap behind the cooperative's question.

The profile ID can't be skipped, because the organization ID and the user profile ID together tie the key to the customer's account with the vendor:

```markdown
- Organization ID: <ORGANIZATION_UUID>
- User profile ID: <USER_PROFILE_ID>
```